**I'm writing a data class for the object Claude's Message Batches API returns on creation. Which fields exist, and which can be null?**

A freshly created two-request batch looks like this:

```json
{
  "id": "msgbatch_01HkcTjaV5uDC8jWR4ZsDV8d",
  "type": "message_batch",
  "processing_status": "in_progress",
  "request_counts": {
    "processing": 2,
    "succeeded": 0,
    "errored": 0,
    "canceled": 0,
    "expired": 0
  },
  "ended_at": null,
  "created_at": "2024-09-24T18:37:24.100435Z",
  "expires_at": "2024-09-25T18:37:24.100435Z",
  "cancel_initiated_at": null,
  "results_url": null
}
```

There are nine top-level fields: `id`, `type`, `processing_status`, `request_counts`, `ended_at`, `created_at`, `expires_at`, `cancel_initiated_at` and `results_url`. Three of them are `null` in this example response, so your class has to allow that for `ended_at`, `cancel_initiated_at` and `results_url`. The `type` is `"message_batch"`, and a new batch starts with a `processing_status` of `"in_progress"`. The `expires_at` timestamp here falls 24 hours after `created_at`.